# Field guide: the evidence Claude's prefix check leaves behind

On Claude models with preserved thinking (`claude-mythos-5-2` and `claude-sonnet-5-5` among them), a thinking block fails the prefix check when earlier content changed after Claude produced it. Each kind of evidence is read differently.

**The position in the 400 error.** A message such as `messages.1.content.0: ... The block is bound to a different conversation` points to the first invalid block, and the edit lies before it. The number can be lower than the index in your `messages` array, because a `role: "system"` message, or a second message of the same role in a row, is counted with the message before it.

**The explanatory sentence.** Where the API can tell, the error names the change: `system`, `tools`, the first differing message or block, content that is missing or new, or an earlier thinking block missing or out of order.

**An `input_transformations` entry.** Its `path` counts every message separately. With the beta header `thinking-binding-controls-2026-08-01`, an entry records reasoning lost without an error through `prefix_mismatch_behavior: "drop_block"`, a batch item, a model switch, or a move to another account. When there is no error, or it names no change, a `prefix_binding_mismatch` entry is a place to start.

**More output tokens.** This is another starting clue in the same situation.

**No trace.** Code that never sends thinking back produces neither an error nor an entry. Confirm directly that requests hold `thinking` blocks.

**A pass with `"error"`.** After you delete the blocks `"drop_block"` drops and keep the thinking produced since, a conversation passes with `"error"` if nothing else changed, and you can stop sending `"drop_block"`.